**The approval page and the Linked platforms page**

The approval page and the Linked platforms page are the only two things that Anthropic gives Linked billing customers in their Claude Console. Linked billing is the beta Claude Platform OAuth feature through which an app charges Claude usage to a customer's own organization. Every other question about the app goes to its operator, including questions about the Claude usage billed to the customer. Operators should tell customers how to get in touch.